So that customers can hold the company to its commitments, Anthropic says it makes public the policies, evaluations and risk reports behind its models. In its Enterprise AI Transformation Guide for Life Sciences, it pairs this with a credential for responsible AI that, by its own account, it was among the first AI companies to earn. That credential is ISO 42001 certification.